**Which platforms give the Claude tool runner its widest API coverage?**

*Filling in a comparison table for an architecture review, so rows and statuses, please.*

The Claude API and Claude Platform on AWS have the widest coverage, and their entries are identical:

| API | Status | Models |
| --- | --- | --- |
| Messages API | Beta | All models |
| Managed Agents | Beta | All models |

These are the two platforms where the SDK tool runner appears for both APIs. The other five platforms have only the Messages API row. One footnote belongs in your table: with Managed Agents, the helper is a session tool runner in the Python, TypeScript and Go SDKs. It runs your tools for a session's custom tool calls and leaves the agent loop to the session.